**Q: I heard the `/wasted-spend` command in Adspirer Social Ads automatically cleans up whatever isn't converting. True?**

Not automatically. In the Adspirer Social Ads plugin for Claude, the command finds the waste and proposes fixes, and those fixes are applied only after you approve them.

```
/wasted-spend
```

What it looks for is Meta and TikTok ad spend that is not converting. The plugin's listing gives campaigns, ad sets, placements and tired creatives as examples of where that spend can sit. If `/wasted-spend` flags a placement, for instance, the proposed fix waits for your approval.